On Monday morning a paid media specialist at a skincare brand is asked how the latest campaigns performed. She would like to get at the advertising numbers from inside Claude and wants to know what is available for that.

Campaign performance is one of the things the Helium 10 plugin for Claude says it can analyze, and Ads is one of the three areas its marketplace listing names, alongside Research and Commerce. Five of the listed tools concern ads queries:

- `execute_ads_query`
- `get_ads_query_list`
- `get_ads_query_materials`
- `get_ads_query_platforms`
- `get_ads_query_schema`

Four of them begin with `get_ads_query_` and end in list, materials, platforms or schema, while `execute_ads_query` is the one named for executing a query. The plugin accesses her brand's own Helium 10 data, and it requires an active Helium 10 Diamond plan. Lower-tier accounts are not supported.